Existing chats, Cowork tasks, projects, connectors, and skills all carry over, and no switch has to be turned on. Anthropic gave both assurances to Claude users about the change that makes everything Cowork does available from any conversation. That change is the merging of Claude Cowork and chat, announced in the Claude changelog as "Claude Cowork and chat are now one Claude."